**True or false: a short quiz on Claude's async tools, with explanations**

The statements concern async tools on the Claude Messages API, where an application replies to a slow tool call with `status: "running"` in a `tool_result` and sends the outcome later. Assume requests to `claude-opus-5-6`.

**1. Switching a Python client to `AsyncAnthropic` turns the feature on.**
False. That class, like the `@beta_async_tool` decorator, belongs to async programming in application code. Async tools describe when a result enters the conversation, and the two ideas are unrelated.

**2. The request needs a dedicated beta header.**
False. The feature has no beta header of its own.

**3. The request needs an extra entry in `tools`.**
True. The wait tool must be declared:

```json
{ "type": "wait_20261101", "name": "wait" }
```

**4. Once `wait` is declared, Claude calls it after every running result.**
False. Claude reserves `wait` for the moment when it has no other work and nothing to say until a result arrives. With other work available it calls other tools, and with something to tell the user it may speak and end its turn. The application has to handle all three responses.

**5. A user who sends a new message while a deployment job runs can get an answer before the job ends.**
True. While the call is running, Claude can reply to the user's next message and describe what is happening.

**6. Other tool calls made during that time need special treatment.**
False. Claude can keep calling the application's other tools, and the application answers them as it normally would.